"Turn off two-step verification" is the setting that disables texted six-digit sign-in codes for a Claude account. To use it, go to claude.ai in a web browser, open Settings > Account, find the Two-step verification section, and click "Turn off" beside it. A dialog appears, where a second click on "Turn off" confirms. Claude then shows "Two-step verification is off," and the user stays signed in. The setting can be changed only shortly after signing in, and Support can't turn it off for the user.